**Q: When Claude Code asks whether I trust a folder, it tells me which settings files it's about to load, doesn't it?**

It does, as of Claude Code 2.1.326. The folder trust prompt names the project settings files that Claude Code will load, both at launch and when you change folders with `/cd`. One detail differs between the two: at launch, the prompt also marks the files that run commands. The release separately improved the trust prompt to say why Claude Code exited.